Vega is a cybersecurity startup based in North America that sells an agentic cyber defense platform to enterprises. Its customers include Fortune 200 companies, global banks and leading healthcare providers. Vega is the subject of a Claude customer case study published on claude.com, which lists the Claude Agent SDK as the product and AWS as the partner.